An "end-to-end" test that injects data after the sending component proves nothing about that component. If all earlier tests were of that kind, and a deploy reports success while its notification never goes out, the sender has not been exercised at all. No part of the pipeline should be trusted until a test runs from the real entry point. The deploy-rollout triage reference in Anthropic's On-Call Kit makes this point and ties it to its fictional incident INC-142, where the gap cost 3 false "verified" claims.